**Q: We're expanding our support bot beyond English-speaking markets. I assumed Claude was basically an English product and we'd need a translation step. True?**

That assumption doesn't match what Claude Platform offers. Multilingual support is one of its listed features: Claude works in many languages, and its performance in them is strong relative to English. A customer who writes in another language can therefore be handled by Claude in that language, without a translation step as the default design. Note the wording, though. The claim is many languages and strong relative performance, so try real support messages in each language you plan to launch.